**Will the LSP plugin recommendation pop up for every language I touch?**

*My repo mixes Go, Python and TypeScript, and I've got all three language servers installed. Am I going to get Claude Code's plugin dialog three times in one sitting?*

You won't. Claude Code shows the **LSP plugin recommendation** dialog at most once per session, and it does so for the first matching file Claude edits. A file matches when a marketplace lists a code intelligence plugin (a plugin that connects Claude Code to a language server) for its extension and the plugin's binary is installed.

So if Claude's first matching edit is a Go file, that session's dialog is about the Go plugin, and Python or TypeScript edits later in the same session don't bring it back.